**Q: Doesn't the S&P Global tear-sheet skill just copy the Capital IQ company summary into the Business Description? That seems like the easy route.**

It is told not to. For the Equity Research Tear Sheet, the skill in the S&P Global plugin (anthropics/financial-services) instructs Claude to write the Business Description as 2-3 tight sentences in its own words, aimed at an analyst audience. The CIQ (S&P Capital IQ) company summary counts as an input, and pasting it verbatim is ruled out. The skill puts it this way: "The CIQ summary is an input; the output should be concise and thesis-oriented." Thesis-oriented fits the document's purpose, which is to support or challenge an investment thesis.